**When frontmatter hooks fire in Claude Code**

Frontmatter hooks, the hooks defined in a Claude Code subagent's markdown file, fire in two situations. One is when the agent is spawned as a subagent, through the Agent tool or an @-mention. The other is when the agent runs as the main session, via `--agent` or the `agent` setting, and in that case they run alongside any hooks defined in `settings.json`. For a project-level agent, the folder holding the agent file must be trusted first.